With a demo due on Friday, a solo developer making a wine-pairing app on Amazon Bedrock has no time to wait for someone to grant access. She wants a Claude model that she can start using herself, with the request format she knows from the first-party Claude API.

Claude in Amazon Bedrock fits. It had been a research preview with access requested through an Anthropic account executive, and on April 16, 2026 it opened to all Amazon Bedrock customers. Claude Opus 4.7 and Claude Haiku 4.5 became available self-serve from the Bedrock console.

Requests went through the Messages API endpoint at this path, which uses the same request shape as the first-party Claude API:

```
/anthropic/v1/messages
```

Availability spanned 27 AWS regions, with both global and regional endpoints. She picks one of the two models in the console and calls that endpoint.